Combining one whole PDF with selected pages of another starts from a newly created document and the two input files, `pdf1` and `pdf2`, each opened with `PDFDocument.load()`. Pages are copied by index and then added one at a time. The full index list from `getPageIndices()` brings over everything, whereas `[0, 2, 4]` brings over just pages 0, 2 and 4. Anthropic's PDF skill reference in anthropics/skills handles this with `copyPages` and `addPage` from the JavaScript library pdf-lib.

```javascript
const mergedPdf = await PDFDocument.create();

const pdf1Pages = await mergedPdf.copyPages(pdf1, pdf1.getPageIndices());
pdf1Pages.forEach(page => mergedPdf.addPage(page));

const pdf2Pages = await mergedPdf.copyPages(pdf2, [0, 2, 4]);
pdf2Pages.forEach(page => mergedPdf.addPage(page));

const mergedPdfBytes = await mergedPdf.save();
```